**Am I right that Anthropic's Sales plugin can show what happens to my number if a big deal falls through? What else does it analyze about deals?**

You're right. In Anthropic's Sales plugin (anthropics/knowledge-work-plugins), `deal-slip-scenario` models the effect on your number if a deal slips, shrinks or is lost.

Three other skills analyze deals from different angles. `deal-review` takes a deep look at one opportunity, giving a health score, risks, qualification gaps and next actions. `deal-advance-gap` identifies what is missing to move a deal to the next stage and to close, with owners and dates. `deal-signals` works across your whole book, raising alerts on deals gone quiet, slipping close dates, champion changes and competitor mentions.